**Credentials are in place and I'm itching to build buttons and slash commands for Zoom Team Chat. What's a sensible way to check that the basics work first?**

Run a minimal smoke test, meaning the smallest send that validates the integration. The Team Chat get-started guide in the Zoom plugin, part of Anthropic's knowledge-work-plugins GitHub repository, makes this its fourth step. For a user-type integration (Team Chat API, messages appear as the user), send one plain text channel message. For a bot-type integration (Chatbot API, messages appear as the bot), send one plain text bot message. The guide has you add advanced features such as buttons, forms and slash commands only after that test.